**Q: First day with Claude Managed Agents in Python. Must I write a system prompt before I can create an agent, and what do I get back?**

A minimal call goes without one. It passes a `name`, a `model`, and a `tools` list holding the built-in toolset, `agent_toolset_20260401`:

```python
agent = client.beta.agents.create(
    name="Coding Assistant",
    model="claude-opus-5-6",
    tools=[
        {
            "type": "agent_toolset_20260401",
            "default_config": {"enabled": True, "permission_policy": {"type": "auto"}},
            "configs": [
                {"name": "web_fetch", "enabled": False},
                {"name": "web_search", "enabled": False},
            ],
        },
    ],
)
print(agent.id, agent.version)
```

The returned agent is reusable and versioned. Save `agent.id` and pass it to later `client.beta.sessions.create` calls, optionally alongside `agent.version`. This example disables both web tools and uses the `auto` permission policy, under which a tool call can pause for your approval.